**How can my code tell which tool Claude wants before choosing a class to parse into?**

*I'm about to add a second tool and don't want to deserialize into the wrong type.*

Read `toolUseBlock.name()`. In the Anthropic Java SDK's beta messages API, a `BetaToolUseBlock` is one tool call from Claude, and `name()` returns the tool name that the call carries. By default that name is the class's simple name converted to snake case, so a class called `GetWeather` shows up as `get_weather`. Test the name first and parse second:

```java
if ("get_weather".equals(toolUseBlock.name())) {
    GetWeather tool = toolUseBlock.input(GetWeather.class);
}
```

Add a similar branch for the second tool. The exception is a class annotated with `@JsonTypeName`: the SDK uses that value as written, so compare against it instead.